"Ask your IT team about your organization's SSH program" is the card that Claude Desktop on Windows shows when an SSH sign-in through a non-Microsoft OpenSSH client, such as that of Git for Windows, needs a prompt that the app can't display. In that situation, only an SSH key that needs nothing typed can sign in. The cause of the failure is named in `ssh.log`.